**Practice exercises: Claude Opus 4.7 identifiers, cache prices and its successor**

**Exercise 1.** This Python dictionary maps platforms to Claude Opus 4.7 model IDs. Which entry is wrong?

```python
MODEL_IDS = {
    "Claude API": "claude-opus-4-7",
    "Microsoft Foundry": "claude-opus-4-7",
    "Claude Platform on AWS": "claude-opus-4-7",
    "Amazon Bedrock": "anthropic.claude-opus-4-7",
    "Amazon Bedrock (bedrock-runtime)": "anthropic.claude-opus-4-7",
}
```

*Answer.* The last one. Amazon Bedrock (bedrock-runtime) needs `global.anthropic.claude-opus-4-7`. The other four are correct. The dictionary also omits Claude Models on Google Cloud, where both the Google managed and the Anthropic managed offerings use `claude-opus-4-7`.

**Exercise 2.** With prompt caching on Claude Opus 4.7, a month's usage is 2M tokens of 5-minute cache writes, 1M tokens of 1-hour cache writes and 30M tokens of cache reads. What is the caching bill?

*Answer.* The rates per million tokens (MTok) are $6.25 for a 5-minute write, $10 for a 1-hour write and $0.50 for a read. The total is $12.50 + $10 + $15 = $37.50.

**Exercise 3.** A workload uses 10M uncached input tokens and 2M output tokens at base prices. How much does moving from Claude Opus 4.7 to Claude Opus 5.6 save?

*Answer.* Claude Opus 4.7 at $5 / $25 per MTok costs $100. Claude Opus 5.6 at $4 / $20 costs $80 for the same token counts, a $20 saving.

**Exercise 4.** Apart from price, what differs after that move?

*Answer.* Claude Opus 5.6 has always-on adaptive thinking (the model decides how much to think), a default effort of `medium` rather than `high`, and an October 2026 knowledge cutoff rather than January 2026. The 1M context window and the 128K synchronous max output are unchanged.